**Q: In code review, someone told me to cut my Claude Messages API request from four cache breakpoints down to one "to save money." Are they right?**

A: No. In Claude prompt caching, a breakpoint (a `cache_control` marker on a block) carries no charge, so one breakpoint or four makes no difference in itself. Your bill comes from three kinds of tokens:

- **Cache writes:** new content stored in the cache, at 25 percent above the base input token price for the 5-minute TTL (time to live).
- **Cache reads:** cached content that gets reused, billed below base input at a rate that depends on the model.
- **Regular input tokens:** whatever isn't cached.

Extra breakpoints decide which sections of the prompt can be cached independently. Keep the four if they serve that purpose.